# Comparison: Forecasting Versus Reporting Cleared Tokens

Developers using context editing on the Claude API (beta, header `context-management-2025-06-27`) have two places to see its effect. Context editing clears content such as old tool results or earlier thinking blocks on the server. The token counting endpoint forecasts the outcome, and the Messages API response reports it. Both return a field named `context_management`, with different contents.

| | Token counting | Messages response |
| --- | --- | --- |
| Python SDK call | `client.beta.messages.count_tokens` | `client.beta.messages.create` |
| Question answered | How many tokens will the prompt use after editing? | Which edits were applied to this request? |
| Inside `context_management` | `original_input_tokens` | `applied_edits` array |

**The forecast.** Pass `model` (such as `claude-opus-5-6`), `messages`, `betas=["context-management-2025-06-27"]` and `context_management={"edits": [...]}` to `count_tokens`, with an edit such as `clear_tool_uses_20250919`. A reply looks like this:

```json
{
  "input_tokens": 25000,
  "context_management": {
    "original_input_tokens": 70000
  }
}
```

The top-level `input_tokens` is the count after editing. The nested `original_input_tokens` is the count before any clearing. Subtracting the first from the second yields the savings, 45,000 tokens in this case.

**The report.** After a real request, `applied_edits` itemizes the work by strategy, with statistics on the content and input tokens cleared. A tool result clearing entry holds `type`, `cleared_tool_uses` and `cleared_input_tokens`:

```json
{
  "type": "clear_tool_uses_20250919",
  "cleared_tool_uses": 8,
  "cleared_input_tokens": 50000
}
```

A thinking block clearing entry, with type `clear_thinking_20251015`, holds `cleared_thinking_turns` in place of `cleared_tool_uses` and keeps the other two fields.

Use the forecast while choosing settings, and use the report to see how much each strategy removed from a live request.